A contractor builds a container image on his desktop, uploads it without any error, and then finds that nothing starts in the cloud. He is deploying Anthropic's Long-Horizon Coding Agent Demo (riv2025-long-horizon-coding-agent-demo), an archived project built for AWS re:Invent 2025 that runs its agent on AWS Bedrock AgentCore.

Processor architecture is the thing to check. The onboarding guide says Docker images must be ARM64 because AgentCore runs on AWS Graviton. An x86_64 image appears to push fine and then silently fails to start in production, so a successful push proves nothing about the architecture. The guide says to always build with the platform flag:

```bash
docker build --platform linux/arm64 -t <ECR_URI>:latest .
```

`<ECR_URI>` stands for the address of the Amazon ECR container registry, which `make show-config` reports. He then pushes the rebuilt image.